Reviewing a deployment plan, a security engineer named Olek sees that a Claude Agent SDK agent will run code submitted by the public under sandbox-runtime, Anthropic's container-free tool for filesystem and network restrictions. He asks what happens if the submitted code attacks the operating system's kernel directly.

Processes sandboxed with sandbox-runtime share the host kernel, unlike processes in virtual machines. A kernel vulnerability could therefore theoretically enable an escape from the sandbox. Some threat models accept this risk. Deployments that need kernel-level isolation should use gVisor or a separate VM. gVisor intercepts system calls in userspace before they reach the host kernel, and a VM runs its own kernel. Since Olek's threat model includes hostile code, he recommends moving the agent to one of those two.